**Effort: the two sides of its trade-off**

Effort is a Claude Platform control over the number of tokens that Claude spends on a response. On one side of the trade is thoroughness, and on the other is token efficiency. A developer turns to effort in either direction: to have Claude spend fewer tokens on a response, or to have it spend more.